**An idle session that never ran its first web search**

Creating an agent without a validation error does not guarantee that its web tools will start. In Claude Managed Agents, which is in beta, a setting on `web_search` or `web_fetch`, such as a domain list or `user_location`, can be valid when saved and invalid by the time a session first initializes that tool. The configuration is checked again at that moment. On failure, the session does not attempt the initialization again. It returns to `idle`, and the event it emits to signal the problem is `session.error`.